Answering phones, scheduling appointments, handling billing questions, qualifying leads and providing customer support are the jobs that the ElevenLabs listing in the Claude marketplace gives for its AI agents. According to that listing, a user creates such an agent, whether voice or chat, by describing what they want, and the agents sound natural. The product that makes these agents is called ElevenAgents.